Before rewriting its lesson-generation agent, a language-learning startup lists its unknowns. The team may move from `claude-haiku-4-5-20251001` to `claude-opus-5-5`, and may switch cloud providers next year. They want to know whether a per-job dollar ceiling survives either move, or whether they need their own metering.

Session budgets cover this. They are hard spend caps on a Claude Managed Agents session, in beta on every model, and both of those models are supported. They are offered through Managed Agents on three platforms, in beta on each:

* Claude API
* Claude Platform on AWS
* Claude Models on Google Cloud (Anthropic managed)

The required beta header is `managed-agents-2026-04-01`. Two limits matter for the plan. Session budgets aren't available on the Messages API, where task budgets are the alternative, and creating a budgeted session is rejected with a 400 error if its agent uses a model with no public list price.